**Custom effects, annotation, camera control and phone invites in the Zoom Video SDK for Web**

Custom effects use `createProcessor(params)`, `addProcessor` and `removeProcessor`, with support reported by `isSupportVideoProcessor`, `isSupportAudioProcessor` and `isSupportShareProcessor`. Annotation involves `startAnnotation`, `stopAnnotation`, `getAnnotationController` and `canDoAnnotation`. PTZ (pan-tilt-zoom) control has `controlCamera(option)` plus `requestFarEndCameraControl`, `approveFarEndCameraControl` and `declineFarEndCameraControl`, which accept a `userId`. Phone features are `inviteByPhone(country, phone, name)`, `cancelInviteByPhone`, `hangup()` and `isSupportPhoneFeature()`. The Zoom plugin's navigation guide puts all four groups on the media `Stream`.

```js
const stream = client.getMediaStream(); // client is the VideoClient singleton
if (stream.isSupportPhoneFeature()) {
  stream.inviteByPhone(country, phone, name);
}
```